Receiving a single finished `Message` object from a long Claude generation does not require a non-streaming call. The Anthropic SDK can read a stream to its end and return the whole `Message`, the same object that a non-streaming request produces. This route matters because the SDK validates non-streaming Messages API requests, checking that each is not expected to run beyond a timeout of 10 minutes.